An intern at a seed-catalog retailer wants to publish just a new scheduled job for Claude Managed Agents. He names one file, but the preview also shows the job's agent, its environment, and an edit to a memory store that a colleague changed last week.

A plan from `ant apply` (the `ant` CLI, version 2.18.0 or later) draws on three sources. It covers the files named in the command. It covers whatever those files reference, applied in dependency order with the IDs filled in, which explains the agent and environment. It also covers everything already tracked in `claude-lock.json`, the file recording each managed resource's ID, which explains the colleague's memory store.

```sh
ant apply --dry-run -v deployments/spring-mailer.md
```

If that plan would create or change something the intern did not write, he stops and asks before applying.